Whether an app loses access after a Claude Enterprise member is signed out depends on whom its token was issued for. Issued for the organization sending the request, the token ends, nearly always immediately and never later than an hour, and Claude Code or the third-party app holding it has to sign in again. Issued to the person's account instead of an organization, it survives, and the request has no way to end it. These are OAuth tokens, the only organization-scoped item that the beta Admin API call `POST /v1/organizations/users/{user_id}/sign_out` ends.